The example Client ID Metadata Document in Model Context Protocol (MCP) proposal SEP-991 (created 2025-07-07, now a Final historical record) describes a public OAuth client named "Example MCP Client". Its `client_id` is the HTTPS URL where the JSON is hosted. Beyond the four required fields, it includes `client_uri`, `logo_uri`, `grant_types` and `response_types`.

```json
{
  "client_id": "https://app.example.com/oauth/client-metadata.json",
  "client_name": "Example MCP Client",
  "client_uri": "https://app.example.com",
  "logo_uri": "https://app.example.com/logo.png",
  "redirect_uris": [
    "http://127.0.0.1:3000/callback",
    "http://localhost:3000/callback"
  ],
  "grant_types": ["authorization_code"],
  "response_types": ["code"],
  "token_endpoint_auth_method": "none"
}
```